A rewrite in Rust was the topic named for the 15:30–16:00 slot, in Japan Standard Time, on the Founder stage at Code w/ Claude 2026 Tokyo. The agenda listed a single presenter for it, Jarred Sumner, with Anthropic as his affiliation. He was due to give the talk under the title "Rewriting Bun in Rust".